Alert lines such as `runner-capacity` firing on 2026-05-08 with thread INC-2021, or `deploy-lag` firing on 2026-07-05 with thread INC-2042, never happened at any real company. They are made-up entries in a pretend #ci-alerts channel scrollback, where most lines link a firing alert to an incident thread and a few show a different outcome:

```
[2026-05-06] 🔔 `ci-disk-pressure-warning` FIRING → auto-resolved 9m later, no action, no incident
```

This invented history serves as a test fixture and is labelled "FICTIONAL" at the top. It lives at `test-fixtures/corpus/alerts-channel.md` in anthropics/oncall-kit, Anthropic's GitHub repository for the On-Call Kit.